**Q: I look after data governance for our Qlik environment. Does the Claude integration do anything for my side of the work, or is it aimed only at people making charts?**

It covers governance work as well. According to the Qlik listing in the Claude Marketplace, users connected to their Qlik Cloud tenant can manage governed assets, and the examples it gives are glossary terms, master dimensions and measures. The listing also says that users can trace lineage end-to-end. Several listed tools carry the names of those assets, among them `qlik_create_glossary_term`, `qlik_create_dimension` and `qlik_create_measure`, each with a matching delete tool. These governance features sit alongside the listing's search, query and dashboard-building features.